**`skill_version_id` and the deprecated `id` in `DeletedSkillVersion` (Claude API)**

`skill_version_id` is a string field of the `DeletedSkillVersion` object, which the Claude API's Delete Skill Version endpoint (`DELETE /v1/skills/{skill_id}/versions/{version}`) returns. It holds the ID of the deleted Skill Version. The object also has a string field named `id`, which is deprecated. Because `id` always has the same value as `skill_version_id`, code should use `skill_version_id` instead.